While testing upload rules, a robotics startup's developer attaches a code file on claude.ai. His server denies the upload, yet Claude still answers questions about the code.

The cause is how text files travel. The startup uses file checks, the Inference hooks beta for Claude Enterprise organizations. The Claude app can read a plain text or code file itself and send its text with the message, as it usually does in the unified Claude experience. Pasted text and voice text go the same way. This text gets no file check, and it can be stored before the AI security server answers.

If the app also uploads a copy of the file, a deny of that copy might not stop the text, which fits his test. He shouldn't rely on file verdicts for code files. Only a prompt check can see that text, so **Check prompts and tool calls** should stay on.